After moving a recipe-planning app from Claude Opus 5.5 to Claude Fable 5.2, a developer notices that response times and results have shifted. No request fails, and the only edit was the model ID.

One cause is a setting that the app never sent. The `effort` parameter controls how deeply the model thinks. Left unset, it is `medium` on Claude Opus 5.5 but `high` on Claude Fable 5.2, so the same request now runs a level above where it used to. The API accepts it without complaint, and the difference appears only in cost, latency, and output.

The developer should set `effort` explicitly in each request instead of relying on the default. Next comes a fresh effort sweep, which compares the levels on the app's own evals. Finally, cost and latency need new baselines measured on `claude-fable-5-2`.